Halfway through adding code that appends each round's scores to a history table, the developer of a bird-identification helper stops to ask whether her eval runner should maintain that table at all.

It should not. In an eval hill-climbing project, where a Claude-powered app is changed and re-scored on a fixed eval each round, the file `trajectory/scores.tsv` is derived output. The report builder regenerates it from each round's result files, and both the full and the lite builder do so. Her runner's job is to write, in the round's `vN/` folder, the per-case rows in `results.jsonl`, the aggregate in `summary.json` and the transcripts in `traces/`. It never writes `trajectory/scores.tsv`. She deletes the append code and runs the report builder whenever she wants the table refreshed.